**Are project tags GA in the Claude Admin API yet? A coworker told me I can call them like any stable endpoint.**

Your coworker has it wrong: managing project tags through the Claude Admin API is in beta. Requests for this feature use the beta header value `ce-project-tags-2026-10-09`.

The paths also share one prefix. Every project tag endpoint lives under `https://api.anthropic.com/v1/organizations/apps`, so you build a URL by appending the endpoint's path to it. Listing your organization's tag keys, for instance, looks like this:

```
GET https://api.anthropic.com/v1/organizations/apps/project_tag_keys
```

Keep the prefix and the beta value in one place in your client, since all of the project tag calls need both.